**Why did the turn right after `stop_reason: "compaction"` produce a 404 in my logs? I'm using the SDK thread helper.**

That 404 is expected. Compaction at a token threshold lets the API summarize a conversation, and message threads (beta) accept one form of the `compact_20260112` edit on the Claude API, Claude Platform on AWS, and Claude in Microsoft Foundry. After a compaction response, the helper's next turn gets a 404. It then replays the full conversation, compaction block included, in a new create request, or it stops using `thread`.

The catch is that a replay has messages ahead of the block, so the API might not store it. If so, the helper replays on every turn or stops using `thread`. Starting a new thread from the block alone sends only the summary.